A data analyst tells the colleague who maintains her team's Claude Code plugin that a setup command showed her a question, but she could not pick an answer. She needed two of the listed features, and the choices looked alike.

The questions come from AskUserQuestion, the tool a slash command uses to ask multiple-choice questions. For the case where a user can't make a selection, the command-development skill in the plugin-dev plugin of anthropics/claude-plugins-official lists four checks: that option labels are clear, that descriptions are helpful, whether there are too many options, and that the `multiSelect` setting is correct.

The last check fits her need for two features, since `multiSelect: true` allows selecting multiple options. For the count, the skill advises 2-4 choices. The maintainer also rewrites the labels and descriptions so that each option is distinct.